Where an index came from tells you whether waiting will help with an inclusion proof request to the beta Access Transparency log. An index read off an event from the Activity Feed is worth another attempt after a brief pause, since a signed checkpoint that covers it follows soon. A position the feed never served might stay uncovered for good. The Compliance API leaves that distinction to you, because `GET /v1/compliance/transparency_log/inclusion` answers both situations with an identical `404`.